A marketing manager drafted a brochure with Claude Sonnet 5, rewrote most sentences in his own voice, had a colleague translate it into Portuguese, and merged it with copy from an older campaign. He wonders whether the final version can still be recognized as Claude's work.

Claude Sonnet 5 weaves an invisible watermark directly into the text that it generates. The watermark follows the words through copy and paste and may survive some editing. His workflow, though, combines the changes that can leave it undetectable: heavy editing or paraphrasing, translation, and mixing into other writing. A check with Claude watermark detection, which is in private preview for eligible organizations and select enterprises, might therefore find nothing in the brochure, and that empty result would not mean that Claude played no part in it.